**Rescuing a paused turn when the thread fails**

A podcast show-notes tool tries to finish a paused reply by sending a continue request on its message thread. The Claude API answers with an `error_code` beginning with `thread_`, and the developer fears that the partial work is lost.

For a request using Resumable Messages (beta), such a code is handled through the thread error table for message threads, with some additions. The turn can be resumed with the full conversation, either in a new thread or without `thread`. That request includes:

- `system` and `tools`
- the earlier turns
- the complete blocks of the paused turn
- the same resumption token
- the same beta headers, which on a thread are `message-threads-2026-08-12` and `resumption-2026-10-08`

This depends on the tool having kept its own copy of the conversation. Resumable Messages also limits which fields can change when resuming, and that limit applies in a new thread too.